A knitting pattern calculator built on the Claude API switches to terse replies once a user starts row-by-row counting. Its code does this by adding a `system` prompt mid-chat, and the developer wants to know what that costs.

With preserved thinking, each thinking block must pass the prefix check, which fails when content before the block has changed. A new `system` prompt sits ahead of every earlier block. This Python SDK call on `claude-opus-5-6` runs for three turns and adds the prompt on the third turn only:

```python
response = client.beta.messages.create(
    model="claude-opus-5-6",
    max_tokens=16000,
    thinking={
        "type": "adaptive",
        "block_binding": {"prefix_mismatch_behavior": "drop_block"},
    },
    system="Answer briefly." if turn == 3 else anthropic.omit,
    messages=messages,
    betas=["thinking-binding-controls-2026-08-01"],
)
```

The third response's `input_transformations` array reports two `thinking_dropped` entries, at `messages.1.content.0` and `messages.3.content.0`, both with reason `prefix_binding_mismatch`. A run can show fewer, because with adaptive thinking `claude-opus-5-6` can skip thinking on a turn.